Running parallel tasks, enforcing guardrails, and chaining tool calls with no need for the user to watch over every step are the abilities that let Claude Code act as an orchestrator for work made up of several steps. Anthropic credits subagents and hooks with giving Claude Code that role, and it explains how they do so in its on-demand webinar "Claude Code Advanced Patterns: Subagents, MCP, and Scaling to Real Codebases."